Progress bars in an aquarium's husbandry app open when the agent begins a stage of summarizing tank logs and close when it finishes one. The developer pairs each finish with a start by their order of arrival and wonders whether that will always hold.

The agent runs dynamic workflows on Claude Managed Agents (beta), whose runs report their stages as phases. Two events cover them:

| Event | Fields |
|---|---|
| `workflow_run.phase_started` | `workflow_run_id`, `workflow_run_phase_id` |
| `workflow_run.phase_ended` | `workflow_run_id`, `workflow_run_phase_id`, `phase_started_id` |

The one extra field, `phase_started_id`, ties a phase's end to its start, and it is what the app should match on. Today phases run one at a time, in the listed order and at most once each, but the API doesn't promise that. Matching by `phase_started_id` rather than by position lets the app accept more than one open phase.